Priya maintains a logistics monorepo where every team has written how-to guides for Claude: one for database tests, one for label printing, one for route planning. She worries that each session reads all of them in full and wastes context.

If those guides are Claude Code skills, that doesn't happen. A skill is a `SKILL.md` file in its own folder under `.claude/skills/`, with a name and a description at the top. To pick one, Claude reads the name and description of every skill it has discovered, and only the chosen skill's full content loads into context.

What does grow is the list itself. With skills spread across many directories of a monorepo, the set of names and descriptions that Claude chooses from can become large. Priya's effort is better spent keeping that list small and its descriptions short than trimming the bodies of guides that rarely get chosen.